A junior Node.js developer is writing the route that receives Zoom notifications. She needs to know where to keep the secret and what to send back for bad and good requests. The Express webhook handler example in the partner-built Zoom plugin (Anthropic's knowledge-work-plugins repository) shows a pattern, shortened here to one case:

```javascript
app.post('/zoom/webhook', (req, res) => {
  const WEBHOOK_SECRET = process.env.ZOOM_WEBHOOK_SECRET;
  
  if (!verifyWebhookSignature(req, WEBHOOK_SECRET)) {
    return res.status(401).send('Unauthorized');
  }
  
  const { event, payload } = req.body;
  
  switch (event) {
    case 'meeting.started':
      console.log(`Meeting started: ${payload.object.topic}`);
      break;
  }
  
  res.status(200).send('OK');
});
```

The secret comes from the `ZOOM_WEBHOOK_SECRET` environment variable. `verifyWebhookSignature` is the example's helper that checks the `x-zm-signature` header, and a failed check returns 401 "Unauthorized" before any event is handled. Otherwise the handler switches on the body's `event` field and responds 200 "OK".